**Q: Has any customer put numbers on the new computer use tool on the Claude Platform?**

One customer quoted by Anthropic in its general availability announcement did. Its agents work inside healthcare and insurance systems that have no API. The customer said: "On the new computer use tool, our longest claims workflow went from 32 minutes to 13, cost per task fell about 30% across every workflow we tested, and completion hit 100%, with no changes to our prompts."

These figures are that customer's own report on its own workflows. The tool in question is the updated computer use tool, which lets Claude take several actions per turn instead of one per model call.